# Self-test: five EFS situations, with answers

These exercises are for administrators of a platform that offers Enterprise Frontier Safeguards (EFS) to its customers on Claude Platform. A "mark" is the platform's record that a customer is eligible.

**1. A colleague can't see EFS eligible in the Claude Console. What two conditions do you check?**
The colleague needs the Organization Admin role, and the organization must have accepted the EFS terms. If both hold, ask the Anthropic account team.

**2. An Organization Admin got access to EFS two hours ago and can't find Encryption keys. Is it time to contact support?**
Not yet. First confirm that **Organization** is selected on the **Data retention** page. The account team or support is the next step if the control is still missing a day after access to EFS was granted.

**3. The list version used for a match isn't offered under Eligibility list version. What comes first?**
Match the customer against the newest eligibility list.

**4. A mark made in the Console shows the type `unspecified` in `policy_attestations`, retrieved with the `platform-efs-attestation-2026-11-05` beta. Does it count?**
Yes. Console marks might carry that type, and they remain valid.

**5. A team wants Anthropic Human Review turned off on the Default Workspace. Which setting allows it?**
None. Anthropic refuses that change on the Default Workspace, and refuses to turn on EFS there as well. The team has to use another workspace.

**Bonus: the Programs page has no Configure control.**
Check the organization's access to EFS.